**Q: "Inner loop of Description and Discernment." Meaning?**

In Claude Academy's "AI Fluency for Creative Work" course, the phrase names a two-part activity that a creator applies to their own practice. First comes articulation: you state what you do, how you do it, and how you work. Next, you use that articulation to create explicit standards, and you evaluate work against them. A songwriter, for example, would write down what her songs are like, the steps she takes to make them, and her behavior as a working creator, and would then turn those statements into standards for judging a piece of work.